A board member at a mid-sized retailer is skeptical of an AI proposal. Before voting, she asks whether any recognizable companies have moved beyond small trials with Claude, Anthropic's AI.

Anthropic's Enterprise AI Transformation Guide for Retail named three: Shopify, L'Oréal and Lotte Homeshopping. In its closing chapter, "Your retail AI roadmap starts today," the guide described them as organizations already going from pilot to production with Claude, and invited other retailers to join them.

The same chapter listed ways to follow up. Her team can contact Anthropic's Sales team to discuss specific retail use cases and implementation strategy, or access Claude through the API, the web interface or Claude for Work to begin piloting. It also pointed to Claude Code for accelerating development of e-commerce features and integrations.